**Browser use and computer use: scope and execution**

The browser use tool lets Claude navigate, read, and interact with webpages in a browser environment that is your own. The computer use tool lets Claude take screenshots and control the mouse and keyboard in a desktop environment. In the Claude API, both are Anthropic-schema client tools: Anthropic publishes the schema and trains Claude on it, while your application carries out each call and returns the outcome in a `tool_result` block.